MCP servers connected to Claude Code let Claude pull data into an artifact while it builds the page. An artifact is a live, interactive web page that Claude Code publishes to claude.ai on Pro, Max, Ultra, Team, and Enterprise plans, built from anything the session can reach. Pulling data at build time differs from connector calls, through which a published page fetches fresh data each time someone opens it.